**Curl one-liner to fetch an external key config from api.anthropic.com?**

Calling the Claude API directly, no cloud provider in between. I have an API key and the key config's ID.

Set `EXTERNAL_KEY_ID` to the config's ID and `ANTHROPIC_API_KEY` to your key, then call the beta Get External Key endpoint:

```bash
curl https://api.anthropic.com/v1/organizations/external_keys/$EXTERNAL_KEY_ID \
    -H 'anthropic-version: 2026-10-21' \
    -H "Authorization: Bearer $ANTHROPIC_API_KEY"
```

The API key travels as a Bearer token in the `Authorization` header. A successful call returns a `BetaExternalKey`, the CMEK external key config with that ID in your organization. This form is for the direct API; Claude Platform on AWS and Google Cloud (Anthropic managed) use other hosts and other credentials.